**Q: New to Zoom development here! All I need is to manage some meetings and get links people can click to join in their browser. Do I have to learn the Meeting SDK for that?**

No. The `zoom-general` skill, the shared routing reference in the partner-built Zoom plugin for Claude (anthropics/knowledge-work-plugins), sends browser join links and meeting resource management to `zoom-rest-api`. It specifically says not to route that request to a Meeting SDK join implementation. The REST path has a boundary, though. When choosing between SDK and REST, the skill reserves REST for resource management, reporting or link distribution, unless the user explicitly asks for a mixed architecture.